Adding a model to `model_map` is the one step for a newer model when a self-hosted Claude Managed Agents server has `inference.provider` set to `gateway`, the value for a model gateway that you run. The setting isn't reserved for new releases: under `gateway`, every model has to be in it. A model newer than the server's release is therefore added like any other, and the servers are restarted after the change.